**Predict the winner: five environments, one zero-argument client**

The Anthropic Python SDK can be constructed with no credentials in code:

```python
from anthropic import Anthropic

client = Anthropic()
```

It then walks its precedence list and stops at the first source that yields a credential. The tiers are (1) constructor arguments, (2) `ANTHROPIC_API_KEY` / `ANTHROPIC_AUTH_TOKEN`, (3) an explicit `ANTHROPIC_PROFILE`, (4) the Workload Identity Federation environment variables and (5) the implicit active profile. Federation exchanges an identity provider's JWT for a short-lived Anthropic token, and its variables include `ANTHROPIC_FEDERATION_RULE_ID` and `ANTHROPIC_IDENTITY_TOKEN_FILE`.

Assume that every source listed below would yield a credential.

| Available to the process | Source used |
|---|---|
| Active profile only | The implicit active profile |
| Active profile and federation variables | Federation variables |
| `ANTHROPIC_PROFILE` and federation variables | The explicit profile |
| `ANTHROPIC_AUTH_TOKEN` and `ANTHROPIC_PROFILE` | `ANTHROPIC_AUTH_TOKEN` |
| `ANTHROPIC_API_KEY` and federation variables | The API key |

Rows two and three show that profiles occupy two ranks. Naming one through `ANTHROPIC_PROFILE` puts it above federation, while a profile that is merely active sits at the bottom and applies only when all four earlier tiers yield nothing.

Row five is the hazardous case. A key forgotten in a shell profile, CI secret or container environment overrides federation silently, so requests authenticate with the key even though federation is fully configured. To see the actual result, run the CLI command `ant auth status` inside the workload, or read the SDK debug logs.

Passing credentials to the constructor changes every row, because tier 1 outranks all environment variables and both kinds of profile.